Treating index 0 of every streamed response as reasoning is an unsafe shortcut in a Claude Messages API client. On `claude-opus-5-6`, a `thinking` block takes that position when Claude thinks, but a response may contain no thinking block at all. A handler can read the `type` of the `content_block` in each `content_block_start` event to learn what it is receiving. The uncertainty comes from the mode that the request chose: with `"type": "adaptive"` in the `thinking` parameter, known as adaptive thinking, the choice to think is Claude's.